# How to size `max_tokens` for a Claude model that thinks

In the Claude Messages API, `max_tokens` is a hard ceiling on total output: thinking and response text share it. Java and PHP spell it `maxTokens`, while C# and Go spell it `MaxTokens`. Since higher effort (`output_config.effort`) spends more tokens, choose the two values together.

**Step 1. Find where your model needs a large limit.**

| Model | Set a large `max_tokens` at |
| --- | --- |
| Claude Fable 5.1 | `high` and above |
| Claude Fable 5 | `high` and `xhigh` |
| Claude Opus 5.5 | `xhigh` or `max` |
| Claude Opus 5, Claude Opus 4.8 | `xhigh` or `max` |

**Step 2. Pick a first number.** For Claude Opus 5 or Claude Opus 4.8 at those top two levels, begin at 64k tokens and adjust after observing real runs. The headroom lets the model think and act across tool calls and subagents.

**Step 3. Account for thinking you did not ask for.** Claude Haiku 5.5 thinks by default, so a limit sized for the visible answer alone may be too tight. You can lower effort to shrink the thinking. You can also send `thinking: {"type": "disabled"}` at `high` effort or below, though effort then cannot vary between turns.

**Step 4. Watch for runs that end before the answer.** Claude Sonnet 5.6 can hit the limit while still thinking, with `max` effort the riskiest level. Either step effort down or raise the limit, which tops out at 128,000 tokens for this model. Stream the response when the limit is large.